A developer building a code-migration service has started writing her own startup script to fetch a customer's repository and set up outbound network routing in each session's container. Her self-hosted Claude Managed Agents release archive already ships both pieces, and a custom sandbox image needs them.

The first is `image-build/with-repositories.sh`, which she copies to `/usr/local/bin/cma-with-repositories`. It clones one session's repositories. The second is `image-build/with-egress.sh`, copied to `/usr/local/bin/cma-with-egress`. It points the session's tools at the egress gateway, if her server runs one.

Both files must be made executable. They run before the worker starts, so she places them in front of the worker's command:

```text
cma-with-egress cma-with-repositories ant beta:worker run ...
```

An image that runs the archive's `kubernetes/sandbox/worker.sh` skips that last step, since the script starts the worker this way.